A chief technology officer planning next quarter's roadmap needs a rough sense of how long another small company took to switch the model behind its live product. If the move would eat the whole quarter, he will postpone it.

One reference point is Vambe, a small Chilean software startup whose platform automates sales conversations on WhatsApp and Instagram for mid-sized Latin American businesses. According to its Claude Platform case study, Vambe had Claude running in production within two weeks. From the decision to full deployment, the move took three weeks. These are Vambe's timelines for its own platform, which had already been built around function calling, the technique of having AI agents execute actions such as booking appointments or processing payments.